**Q: The `expected` block in a commerce-evals case has a lot of keys. Am I right that I only fill in the ones my case is testing?**

Yes. In the commerce-evals skill of the commerce-builder plugin (anthropics/commerce-agents), `expected` holds only the keys the case is about. The full set is:

- Tools: `calls_tool`, `calls_one_of`, `never_calls`, `max_tool_calls`
- UI: `ui_components`, `no_ui`
- Cart: `cart_contains`, `cart_item_count`, `cart_not_contains`
- Changes: `staged_change_kinds`, `no_applied_changes`
- Memory: `memory_contains`, `memory_not_contains`
- Skills: `skill_loaded`, `skill_not_loaded`, `no_skill_load`
- Reply: `reply_includes`, `reply_omits`
- Judge: `rubric`

Any ids that appear in `expected`, or in the case's `state` precondition, are real ids from your own fixtures.